# Forum thread: can I drop the listing block from saved history?

**Asked:** My Python app uses the MCP connector (beta) in the Claude Messages API to reach a remote Model Context Protocol (MCP) server, with `mcp-client-2026-09-15` and `claude-opus-5-6`. Responses begin with an `mcp_tool_listing` block. Can I delete it before saving the turn?

**Answer:** Keep it. The block is the API's record of the server's tools. The API reuses that record, rather than asking the server again, when you return the assistant message unchanged and go on sending the same MCP beta header. An edited message no longer meets that condition. This matters if your conversations have thinking blocks: a change in an unpinned list can make the next request fail the prefix check on thinking blocks with a 400 error.

To avoid listing blocks in new conversations, pin the list yourself. Here `first` is the response to an unpinned `client.beta.messages.create` call made with `betas=["mcp-client-2026-09-15"]`:

```python
listing = next(block for block in first.content if block.type == "mcp_tool_listing")
toolset = {
    "type": "mcp_toolset",
    "mcp_server_name": "example-mcp",
    "tools": [
        {"name": tool.name, "description": tool.description, "input_schema": tool.input_schema}
        for tool in listing.tools
    ],
}
```

Resend with `tools=[toolset]` and store the response as `second`; `[block.type for block in second.content]` will show no listing. The API skips the server query, and the toolset consists of precisely those entries, with any `default_config` and `configs` applied.

**Follow-up:** Can I connect another server later in the same conversation?

**Answer:** Yes. Send `inline-tools-2026-09-15` as well as your pinning-capable header, which is `mcp-client-2026-09-15` or `mcp-client-2026-11-21`. Use only one of those two, since `mcp-client-2026-11-21` combined with another `mcp-client` header returns a 400 error.